The Claude Opus 5.5 and Claude Fable 5.1 advisor pairing scored 90.1% at $2.92 USD per attempt on Anthropic's internal agentic-coding benchmark. Claude Opus 5.5 at `high` effort was the executor, the model carrying out the task, and the released Claude Fable 5.1 was the advisor it consulted. The executor's share was $1.36 USD and the consultations cost $1.55 USD. Claude Opus 5.5 alone at `high` cost $1.38 USD, so the advice removed almost none of the executor's cost.